To keep long answers from being cut short, the maker of a home-brewing assistant sets the output allowance to an enormous number. The same afternoon she hand-edits the definition of a function that lets Claude look up hop varieties. Now the Claude API rejects every call with HTTP 400.

Either edit can explain it. The API returns a 400 validation error, of type `invalid_request_error`, when `max_tokens` exceeds the model's limit. It returns the same kind of error when a tool definition has an invalid schema. A 400 is not retryable, so she has to correct the request. She lowers `max_tokens` to a positive integer within the limit of the model she is calling, then repairs the tool's schema. Reverting one edit at a time, and reading the error's `message` field after each attempt, shows whether one fault or both are present.